**I got a response back from Claude with the bash tool turned on. How do I find the command, and what if Claude wants a fresh shell?**

Walk through `response.content` and pick the blocks whose `type` is `"tool_use"` and whose `name` is `"bash"`. Each is a request from Claude, through the Claude API's bash tool, for your application to act. Check `restart` first, and fall back to `command`. With the Python SDK:

```python
for content in response.content:
    if content.type == "tool_use" and content.name == "bash":
        if content.input.get("restart"):
            bash_session.restart()
            result = "Bash session restarted"
        else:
            command = content.input.get("command")
            result = bash_session.execute_command(command)
```

`bash_session` is your own wrapper around a long-lived bash process. Its `restart()` kills the process, waits for it to exit and starts a new one, while `execute_command()` runs a command and returns the output. Send each `result` back in a `tool_result` block.